# House rules for `.with_streaming_response` in Python code

These four rules cover code that uses the Anthropic Python SDK's `.with_streaming_response` property, which lets an application stream the HTTP response body of a Claude API call itself.

**Rule 1: Open it with a context manager, every time.** The SDK requires one so that the response is reliably closed. Synchronous code writes `with`, and code on the async client writes `async with`.

```python
with client.messages.with_streaming_response.create(
    max_tokens=1024,
    messages=[{"role": "user", "content": "Hello, Claude"}],
    model="claude-opus-5-6",
) as response:
    print(response.headers.get("request-id"))

    for line in response.iter_lines():
        print(line)
```

The header lookup sits inside the block, ahead of any body read.

**Rule 2: Remember that nothing is read until you ask.** The body stays untouched until a reading method runs. To take it whole, call `.read()`, `.text()`, or `.json()`. To get the object that the method ordinarily returns, call `.parse()`. On the async client, put `await` in front of any of those four.

**Rule 3: Use an iterator when you want pieces.** Three are available: `.iter_bytes()`, `.iter_text()`, and `.iter_lines()`. A synchronous client loops over them with `for`, and an async client loops with `async for`.

**Rule 4: Don't substitute `.with_raw_response` when timing matters.** That property also exposes the HTTP response, but it reads the full body when the request is made, so the read is finished once the call returns. The exception is a method that streams its result, for example a call that passes `stream=True`. Code that has to decide for itself when the body is read belongs on `.with_streaming_response`.